**`limit` in List Agent Versions (Amazon Bedrock)**

`limit` is an optional query parameter of List Agent Versions (`GET /anthropic/v1/agents/{agent_id}/versions`), a beta Managed Agents endpoint of the Claude API on Amazon Bedrock. It is a number in int32 format that sets the maximum number of results per page. When a request leaves it out, the default of 20 applies. The highest allowed value is 100.

```
GET /anthropic/v1/agents/{agent_id}/versions?limit=50
```